A platform administrator named Wen runs a telemetry collector that accepts tokens valid for only fifteen minutes. Claude Code sends the token in request headers that get regenerated periodically, yet the collector starts rejecting data partway through long sessions.

The refresh interval is longer than the token's life. Claude Code refreshes dynamic OpenTelemetry headers at the interval set by `CLAUDE_CODE_OTEL_HEADERS_HELPER_DEBOUNCE_MS`, which is given in milliseconds and defaults to 1740000, or 29 minutes. Wen shortens it to ten minutes so that the headers are renewed while the token is still good:

```bash
export CLAUDE_CODE_OTEL_HEADERS_HELPER_DEBOUNCE_MS="600000"
claude
```

A shell export lasts only for that terminal session. To apply the interval every time `claude` runs, Wen can put the same name and value under the `env` key of a `settings.json` file.